**Unified HIPAA got enabled on our org. Can the API tell me who initiated it, us or Anthropic?**

Yes. Query the Compliance API with `GET /v1/compliance/activities` and look for the activity type `org_hipaa_full_configuration_enabled`. That activity marks the enablement of the unified HIPAA configuration, the one that extends the HIPAA configuration to unified Claude, Claude Code cloud sessions and other cloud features. Its `reason` field explains why it was enabled. A value of `"admin_opt_in"` means an administrator of your organization turned it on. A value of `"enabled_by_anthropic"` means Anthropic enabled it for the organization. The field can also hold `"unspecified"`, so code that branches on it needs to handle three values.